# How to give a feature to a single directory group in Claude for Government

In Claude for Government, administrators set product behavior on the Config page (**Settings > Config** in the admin portal). A directory group is a group that your identity provider pushes over SCIM, and you select it in the scope bar, which shows whose settings you are editing. The steps for enabling a feature for one group and nobody else depend on the kind of setting.

**For a simple value, such as Code in Claude Desktop** (the most specific level that sets it wins):

1. Turn the feature off on the organization's Config page.
2. On that page, choose the group in the scope bar.
3. Turn the feature on.

**For a product switch that stays off until some level turns it on, such as Claude Code:**

1. Leave it unset for both the tenant and the organization.
2. Turn it on for the group.

An off saved at the tenant or organization beats the group's on, so clear it first. Expand the setting at that level, select **Reset to default**, and save. The reset removes only that level's value and falls back to whatever the level above provides. Values at other levels remain in effect.

**For all organizations at once**, make the same changes on the tenant Config page and choose **Must use this value** for the group. That option is a lock, and it stops an organization's own value from overriding the group's. You cannot also lock the feature off for everyone else, since such a lock would cover the group as well. An organization can therefore still enable the feature for its own members.